A complete list of Anthropic's messages about your Safety Cases or your whole organization comes from the Safety Cases API, not from storage. Enterprise Frontier Safeguards (beta) delivers some of these messages as files in the Case bucket and leaves others unwritten. Those that do arrive are stored on Amazon S3 at `review-notices/<id>.json`, and their contents stay fixed because Anthropic never edits them. Each such message, whether it names one Safety Case, several, or none in particular, is a Safety Notice.